Mei, a program manager at a retail chain, has to sketch a timeline for bringing Claude to a dozen departments and does not want to open the doors to everyone at once. Claude Academy's rollout playbook describes a typical sequence of three phases.

Phase 1, Pilot, validates the configuration and produces first proof points with a small group of champions, the enthusiastic adopters who drive peer adoption. Phase 2, Expansion, turns those proof points into department-level adoption. Phase 3, Scale and Monitor, reaches the remaining departments and shifts from launch mode to an operating rhythm.

One prerequisite applies before Mei schedules anything: the phases assume that the Setup and Configuration steps in the Claude Enterprise Administrator Guide are complete. The pace is hers to adapt to her organization.